**Worked example: classifying one request**

An operator of a furniture store's website finds this User-Agent header in the access log and wants to know what sent it:

```
Mozilla/5.0 (X11; Linux x86_64) AppleWebKit/537.36 (KHTML, like Gecko; compatible; Claude-Agent/1.0) Chrome/154.0.0.0 Safari/537.36
```

**Step 1: read the header.** Most of it looks like an ordinary browser's description of itself, and that is expected. When a Claude product uses an Anthropic-hosted browser to complete a task for a user, the request is made by a real browser on Anthropic's infrastructure, and it sends that browser's own User-Agent header. The addition is the token `Claude-Agent`, visible here as `Claude-Agent/1.0`. It indicates that a hosted Claude agent is driving the browser.

**Step 2: choose the search term.** To find similar requests, the operator searches the log for `Claude-Agent`. Searching for the whole line would be a mistake, since the other parts of the string can change and later requests might not match it.

**Step 3: check the origin.** The operator takes the request's source IP address and compares it with the addresses at https://claude.com/.well-known/sail, in the listing under Claude-Agent. Traffic from Anthropic-hosted agentic browsers comes from those addresses. The current file is the one to use, because the addresses may change over time. This step cannot be skipped, as anyone can send the same header. In this example the address is listed, so the request is genuine.

**Step 4: decide.** With the token and the published addresses together, the operator can identify this traffic and choose whether to allow it on the store's site.